When a shell profile looks clean but Claude Code still doesn't use the new Claude Enterprise login after a Console migration, two more places deserve a look. One is the `env` block of Claude Code's settings files, both `~/.claude/settings.json` and the `.claude/settings*.json` files kept in repos. The other is a group of variables, beyond the Console API key, that also sidestep or override `/login`: the flags `CLAUDE_CODE_USE_BEDROCK`, `CLAUDE_CODE_USE_VERTEX` and `CLAUDE_CODE_USE_FOUNDRY`, plus `ANTHROPIC_BASE_URL` and `CLAUDE_CODE_OAUTH_TOKEN`.